**Q: What does Claude Desktop on 3P do if our managed MCP server rejects the token before it was supposed to expire? And what if the token script itself breaks?**

When the server answers HTTP 401 or 403, Claude Desktop runs the headers helper again (the executable in the entry's `headersHelper` key). If the new headers differ from the old ones, it retries the request one time.

The result of a helper failure depends on when it happens. On a connection that's already open, Claude Desktop holds on to the headers it currently has. While the server is still connecting, a failed helper makes Claude Desktop show that server as needing authentication.